**Q: Which endpoint makes a new Claude Tag Bundle, and does Claude get access in Slack as soon as it exists?**

Send `POST /v1/organizations/claude_tag/bundles`, the Create Bundle endpoint of the Claude Tag API. It is in beta, so include `experimental-claude-tag-2026-10-21` in the `anthropic-beta` header.

Creating it gives Claude no access. A Bundle is a named set of access (connectors, Plugins, repositories, credentials, and domains) that Claude can use in a Slack channel or a Slack workspace, but a freshly created one grants nothing and is not attached to anything. A successful 200 response means the Bundle exists with its name and identifier, not that Claude has gained any access in a channel or workspace.